An engineering lead running a document pipeline sends every step, from hard planning to routine bulk work, through the same model and suspects she is either overpaying or underperforming. The Kepler team, makers of the Kepler Finance research platform, address this in a best practice called "Match models to stages," listed in Anthropic's April 30, 2026 article. They recommend Claude Opus for complex reasoning and Claude Sonnet for constrained, high-throughput tasks. Their reason: "Running everything on one model leaves either quality or cost on the table." At Kepler, that meant Opus 4.7 for decomposing intent, resolving ambiguity and producing structured execution plans, and Sonnet 4.6 for higher-throughput stages with more constrained tasks. The lead would sort her stages the same way before assigning a model to each.